When she was asked how she wanted her paperwork delivered, Priya, who owns a dog-grooming salon, shrugged and said it depends. Now she needs a job post and wonders what form it will arrive in.

She will get a styled page. In Anthropic's Small Business plugin, the answer "whichever fits the moment" is treated the same as having no preference at all. According to the plugin's `shared/document-format.md`, both cases lead to one default: the skills it governs render the document as a house-style HTML artifact and nothing else.

One condition changes that result. If a specific downstream mechanism requires a real file, such as DocuSign e-signature routing or an upload field that accepts only files, the file is produced regardless of preference. Without such a requirement, Priya's job post comes as the HTML page alone.